**I denied someone's request for more usage on our Claude Enterprise plan yesterday, and now I've changed my mind. Are they locked out of a higher limit for a month?**

They aren't. Once an admin declines a spend limit increase request, its status becomes `denied`, and claude.ai hides that member's request button for 30 days, counted from the request's `resolved_at` timestamp. The 30 days restrict only the member's ability to ask again. An admin can still raise the member's limit directly at any time.

With the Claude Enterprise Admin API (public beta; it needs an Enterprise plan with usage credits enabled), you do that by sending the new amount to `POST /v1/organizations/spend_limits` with a key that has the `write:spend_limits` scope.